**Q: On reconnect I found a thread sitting idle with `retries_exhausted` and calls that never got results. Should I answer them?**

Drop them from your pending list. In a Claude Managed Agents session with async tools (beta, header `managed-agents-2026-04-01`), when an idle thread's latest `session.thread_status_idle` event has `retries_exhausted`, the server closes that thread's calls the next time the thread runs.

Two details decide whether the rule applies. The thread must be idle, and only its latest idle event counts. To match an idle event to its thread, use `session_thread_id`. The spelling differs by SDK language: `sessionThreadId` in Java, `sessionThreadID` in PHP, and `SessionThreadID` in C# and Go.